**Using a Google Cloud project for Claude Code**

A team that reaches Anthropic's Claude API through a Google Cloud project isn't limited to Messages API calls and Claude Managed Agents. The same project can also be used with Claude Code. Before relying on a specific Claude Code feature, the team can look up its availability, along with the setup steps, in Claude Code's own guide at code.claude.com. The offering that provides this route is called Claude Models on Google Cloud (Anthropic managed).